A manufacturing dashboard team runs its own MCP server on port 8443 at an internal hostname and wants an unattended reporting agent to call it without a stored secret. One engineer suggests going through an MCP tunnel.

Workload authorization grants, a Claude Managed Agents beta available by request, give an agent that secretless access through a `wag` credential, but its `mcp_server_url` field has firm rules. The value is the server's `https` URL as declared on the agent, and it must meet all of these conditions:

- It is at most 2,047 characters long.
- It uses the default port.
- Its hostname is public and ASCII, without a trailing dot.
- It embeds no username or password.
- It doesn't point to an MCP tunnel.

Both the current address and the tunnel idea are ruled out. A URL shaped like `https://mcp.example.com/mcp` fits, and the server must also support these grants.